Remove Plugin Installation Setting, the Plugins API endpoint at `DELETE /v1/organizations/plugins/{plugin_id}/installation_settings/{target}`, accepts an Admin API key with the `write:plugins` scope as its credential. The key can be sent as a bearer token, for example with the header `Authorization: Bearer $ANTHROPIC_API_KEY`. The endpoint removes an organization-owned Plugin's installation setting for the organization or for one RBAC Group, and it is available to Claude Enterprise organizations only.